Marisol is in-house litigation counsel, and one escalation contact in her saved setup is out of date. She doesn't want to sit through the entire onboarding interview again or open a config file and edit it by hand.

The litigation-legal plugin in Anthropic's claude-for-legal GitHub repository has a skill for this case. `/litigation-legal:customize` offers guided customization of the litigation practice profile, the stored description of how a lawyer works. It lets her change one thing without re-running the whole cold-start interview (the initial setup) and without hand-editing YAML.

Its argument is a section name or a description of the change:

```
/litigation-legal:customize update my escalation contact
```

The skill is meant for requests worded like "change my [thing]", "update my profile", "edit my config" or "customize".